An integration test at a freight invoicing startup asserts that a case fetched from Anthropic over HTTP has the same timestamps as its copy in the company's bucket. The test fails intermittently.

The two copies aren't meant to match exactly. The Safety Cases API (beta, part of the Compliance API) reports times with fractions of a second, such as `2026-11-23T18:42:07.106255Z`. A Safety Case file, which Anthropic can write to a bucket in your own cloud account, uses whole seconds, and its `created_at` can be slightly earlier. The `updated_at` field also follows different rules. In the API it changes as well when a Safety Notice, a message from Anthropic, names the Safety Case. In the file it changes only when Anthropic writes the file. The test should pair the records by `id` and drop the timestamp equality check.